# Decision guide: is this a job for the client-letter skill?

The client-letter skill in the legal-clinic plugin of Anthropic's claude-for-legal repository handles routine client correspondence from templates. A clinic student can work through these questions before reaching for it.

**Who will read the letter?** If the reader is opposing counsel or a court, the skill does not apply. It treats those readers as a different audience that needs a different skill, either `/draft` or `/status court`.

**Does the letter carry bad news?** A case closing, an adverse ruling, or word that the clinic can't help all fall outside the skill. Messages like these need thought rather than a template, and the skill says to flag them for the professor.

**Does the letter give an opinion or a recommendation?** A letter that would say "here's what I think about your case" or "here's what you should do" is substantive advice and is not routine. It belongs to `/status client` or to a conversation with the professor first.

**Is it a short progress note?** A routine "we filed it" or "we're waiting" message fits the skill's "Brief status update" template. When the client needs a fuller status update, `/status client` is the route.

| The message | Where it goes |
|---|---|
| Routine "we filed it" or "we're waiting" note | client-letter, Brief status update template |
| Fuller status update | `/status client` |
| Substantive advice | `/status client`, or talk with the professor first |
| Case closing, adverse ruling, can't help | Flag for the professor |
| Anything to opposing counsel or a court | `/draft` or `/status court` |